**What the Zoom Probe SDK does and how it is arranged**

The Zoom plugin is a partner-built Claude plugin in the anthropics/knowledge-work-plugins GitHub repository. Its probe-sdk skill gives the Zoom Probe SDK one job, which is done before any real-time media starts. The SDK answers the question: "Can this user/device/network support an acceptable experience?"

The skill lays out the architecture as follows:

```text
User Browser
  -> Probe SDK (Prober, Reporter)
     -> Media APIs (permissions/devices)
     -> Renderer path (video tag / WebGL / WebGL2 / WebGPU)
     -> Network probing runtime (JS/WASM + domain endpoint)
  -> Diagnostic stats stream + final report
  -> UI gating decision (allow join / warn / block)
```

Read from the top, the model starts in the user's browser, where the SDK runs with its two classes, `Prober` and `Reporter`. Beneath them sit three parts. Media APIs handle permissions and devices. The renderer path is one of a video tag, WebGL, WebGL2 or WebGPU. The network probing runtime combines JS/WASM with a domain endpoint.

Two outputs come from this work: a stream of diagnostic stats and a final report. They feed the gating decision, the point at which the user interface allows the user to join, shows a warning, or blocks.

The skill also orders the work in time as a lifecycle of five steps. An app initializes the SDK, deals with permissions and devices, runs targeted diagnostics, runs comprehensive diagnostics, and ends with tear-down and cleanup.